**My `POST /v1/agents` body for a Claude Managed Agents reviewer has the model, the prompt, and now I'm adding the GitHub token and branch. Does that sound right?**

The model and prompt are in the right place, but the GitHub details go in a different request. For a code-review setup on the `managed-agents-2026-04-01` beta, the `POST /v1/agents` body holds `name`, `model`, `system` and `tools`. The repo URL, token and branch travel together in the `resources` array of `POST /v1/sessions`, which you call after the agent exists:

```json
{
  "agent": { "type": "agent", "id": "agent_abc123", "version": 1 },
  "environment_id": "env_abc123",
  "async_tools": { "type": "enabled" },
  "resources": [
    {
      "type": "github_repository",
      "url": "https://github.com/owner/repo",
      "mount_path": "/workspace/repo",
      "authorization_token": "ghp_...",
      "checkout": { "type": "branch", "name": "feature-branch" }
    }
  ]
}
```

Move the token into `authorization_token` and the branch into `checkout`.